**Whatever goes wrong with our EFS Cloud Storage bucket, re-running the Terraform apply puts it right, correct?**

Only for some problems. To restore an Enterprise Frontier Safeguards (EFS, in beta) bucket on Google Cloud, match the fix to what changed:

* **Grants or settings changed:** apply again with the same values, and check that the plan destroys nothing.
* **Custom role deleted:** an apply won't bring it back. Run `gcloud iam roles undelete` within 7 days.
* **Key version disabled:** run `gcloud kms keys versions enable`. If the version is scheduled for destruction, run `restore` first.
* **Anything else:** contact your Anthropic account team.

Act quickly, because data from failed writes can be lost unless the bucket is restored within about 46 hours of the request.